**A further place for the client certificate in Claude Desktop on 3P**

A certificate in the device's operating system store and in its PEM files doesn't cover every kind of Code session in Claude Desktop on third-party (3P). With a gateway that demands a TLS client certificate (mutual TLS, or mTLS), some sessions require Claude Code to have one in a further location. Supplying it through newly created managed settings risks replacing Claude Desktop's policy, sandbox included. The locations concerned are the SSH host for sessions over SSH, and the distribution for sessions in Windows Subsystem for Linux (WSL).